**The Claude Code dashboard in the Console is too basic for us. I assume wiring up OpenTelemetry is the only step up?**

There is an option between those two. The Claude Code Analytics API, part of Anthropic's Admin API on the Claude API, gives you richer data than the basic Analytics dashboard in the Claude Console (`platform.claude.com/spending/claude-code`), and it spares you the complexity of the OpenTelemetry integration. You send an HTTP request to `/v1/organizations/usage_report/claude_code` with Admin API credentials and a date, and you get that day's aggregated Claude Code metrics back. For a team that has outgrown the Console dashboard but doesn't want the work of an OpenTelemetry setup, the Analytics API is the feature to try.